`/plugin install` adds the Telegram or Discord channel plugin to Claude Code. Channels are MCP servers that push events into a running session; they are in research preview, and their plugins require Bun. Run `claude` in your terminal, then paste one of these at the Claude Code prompt:

```
/plugin install telegram@claude-plugins-official
```

```
/plugin install discord@claude-plugins-official
```

A panel opens. Choose **Install for you (user scope)** to have the plugin in all your projects. `Plugin is now active.` marks the end of the install.